**Q: `quickdesign spy add` takes ~10s. Why?**

The wait comes from the first ad scrape. When you register a brand in QuickDesign's Spy Brands competitor ad library, QuickDesign's backend (the BFF) calls `fetchEnrichAndSaveBrandAds()` inline, after inserting the brand row and before sending its response. That function uses the Meta API, with a Playwright fallback, to get the brand's ads. It enriches them with creative previews and then upserts them. Since this runs inside the same request, the CLI call returns only after the scrape ends, which puts the total at about 10 seconds.